**I'm about to start an Android app on Zoom's Video SDK and the API is huge. Does the Zoom plugin for Claude say which parts matter most?**

Yes. The partner-built Zoom plugin for Claude, in Anthropic's knowledge-work-plugins GitHub repository, has a video-sdk skill with an Android reference map, and that map lists five API areas of the Zoom Video SDK for Android to focus on. The first is session lifecycle and join context. Next come the audio/video helpers and the participant/user helpers. The fourth area covers the share, chat and command channels, and the fifth is raw data interfaces and delegates. You'll find the map at `partner-built/zoom-plugin/skills/video-sdk/android/references/android-reference-map.md`.